**Runbook: a nightly job may have overwritten agent memory (Claude Managed Agents)**

An overnight sync job writes to a Managed Agents memory store with its own API key, and this morning an agent's notes look wrong. A memory store holds text documents called memories. Every mutation of one is captured as a memory version, an immutable snapshot whose ID begins with `memver_`. Send `anthropic-beta: agent-memory-2026-07-22` on these beta requests, without the `managed-agents-2026-04-01` value, because the pair returns a 400.

**List the job's changes.** ListMemoryVersions accepts `api_key_id`, and `created_at_gte` with `created_at_lte` limits the results to last night.

```
GET /v1/memory_stores/{memory_store_id}/memory_versions?api_key_id={api_key_id}&created_at_gte={start}&created_at_lte={end}
```

If an agent session is the suspect, filter by `session_id` instead.

**Sort the damage by kind.** Each version's `operation` is `created`, `modified` or `deleted`. Overwrites appear as `modified`, and passing `operation=modified` as a filter returns just those.

**Open the history of the affected memory.** Query the same endpoint with `memory_id`. Results run from newest to oldest, so read downward past the job's entry to reach the state before it.

**Read the earlier text.** GetMemoryVersion returns the fields that the list shows plus the complete `content`.

```
GET /v1/memory_stores/{memory_store_id}/memory_versions/{version_id}
```

**Write it back.** UpdateMemory, `POST /v1/memory_stores/{memory_store_id}/memories/{memory_id}`, changes a memory's `content` by ID, so the recovered text can be sent there. It accepts an optional `content_sha256` precondition and answers a mismatch with a 409 (`memory_precondition_failed_error`).